To decide which Claude features each group of members can reach, an organization on the Enterprise plan assigns custom roles to those groups. Only Enterprise supports this approach. There is no built-in baseline to fall back on: once someone's setting is "Custom roles", group assignments determine their access entirely, and they carry no default permissions of their own.